# Onboarding note: three questions before limiting a Claude Mythos 5.1 agent

Welcome to the team. Your first ticket asks you to "put a limit on" our Claude Mythos 5.1 agent. On Claude Platform that phrase can mean several things, so settle these questions first.

**Which API runs the agent?** A task budget, which tells the model how many tokens it has for a full agentic loop, belongs to the Messages API. If the agent is built on Claude Managed Agents, task budgets are unavailable and the ticket calls for session budgets instead.

**Which platform serves the model?** Task budgets are in beta on select models. Claude Mythos 5.1, along with Claude Mythos 5.2 and Claude Mythos 5, is listed on the Claude API, Claude Models on Google Cloud (both Anthropic managed and Google managed) and Microsoft Foundry (hosted on Anthropic). Two platforms offer task budgets without listing any Mythos model: Claude Platform on AWS and Microsoft Foundry (hosted on Azure).

**Is the limit guidance or enforcement?** The value in `output_config.task_budget` is advice. Claude Mythos 5.1 receives a running countdown to pace its work, and the API does not stop it when the budget runs out. For a hard ceiling on each request, set `max_tokens` as well.

If the answers point to a task budget, the `output_config` value has this shape:

```json
{"task_budget": {"type": "tokens", "total": 80000}}
```

Send it with the beta header `task-budgets-2026-03-13`. Beta headers give access to experimental features and new model capabilities that are not yet part of the standard API, and task budgets are among them. Size `total` from measured usage, because a budget that is clearly too small might lead Claude Mythos 5.1 to decline the task, narrow it sharply or stop early.